**Which headers are shared between AWS and Google Cloud?**

*I'm writing one helper that updates Managed Agents deployments on both clouds. Do AWS and Google Cloud each need their own version and beta header values?*

No, three headers are identical for Update Deployment (`POST /v1/deployments/{deployment_id}`) on Claude Platform on AWS and on Google Cloud (Anthropic managed):

```bash
-H 'Content-Type: application/json' \
-H 'anthropic-version: 2026-10-21' \
-H 'anthropic-beta: managed-agents-2026-04-01'
```

The endpoint is in beta, and `managed-agents-2026-04-01` is the beta value to send. Your helper can define these three once. What it has to vary is the URL and the authentication. AWS uses SigV4 signing and adds the `x-amz-security-token` and `anthropic-workspace-id` headers, while Google Cloud uses an `Authorization: Bearer` header holding a `gcloud` access token.